**Q: One of our engineers belongs to two of our Enterprise orgs. I assumed her Claude instructions were set per org, but the Compliance API shows identical text for both. Is that a bug?**

That's expected. The beta endpoint `GET /v1/compliance/organizations/{org_uuid}/user_preferences` in the Claude Compliance API returns two values per member: the "Instructions for Claude" text and the "Global instructions" text for Cowork, Claude's desktop agent. Neither is stored per organization. Both are account-level settings, so they follow the person's account, and the endpoint returns the same text under every Enterprise organization she is a member of. Querying a second organization's UUID won't reveal a different version of her instructions.